# How to Contribute a Problem Statement to the MCP Enterprise Interest Group

The Enterprise Interest Group (Enterprise IG) gathers gaps that enterprises find when deploying Model Context Protocol (MCP) in production. These steps take a gap from first post to delivered recommendation.

1. **Check that the topic fits.** The group deals with enterprise deployment challenges. General MCP support, onboarding help and introductory questions are out of scope.
2. **Remove the vendor angle.** Describe the issue as a protocol-level pattern. The group does not discuss solutions tied to a specific product or vendor, and every discussion must remain vendor-neutral.
3. **Post it asynchronously.** Problem statements and use cases are submitted through GitHub Discussions or Discord threads. The group's Discord channel is #enterprise-ig.
4. **Follow it to the monthly meeting.** Contributions are reviewed at the Working Session, which takes place once a month and lasts 60 minutes. The session covers use case discussion, pain point cataloging and coordination across groups.
5. **Watch the review period if it becomes a recommendation.** A recommendation to a Working Group is finalized by lazy consensus among participants, which means that the absence of objection counts as approval. It is posted on GitHub for 7 days of review, and it is considered approved when nobody objects.
6. **Leave delivery to the facilitators.** They package each approved recommendation and take it to the relevant Working Group or Interest Group.

Participants who disagree with a recommendation need to say so during the 7-day review on GitHub, since silence lets it pass.